# Handoff note: trying the orchestration mode prototype, and knowing its limits

You are inheriting a prototype based on Anthropic's Python orchestration mode example for the Claude API. It runs `claude-opus-5-6`, and while the mode is on, the model may launch parallel subagents through a Workflow tool without asking first.

To see it work, change into the root of a repository and give it a real job:

```bash
python orchestration_mode.py "Review this repository for flaky tests and propose fixes."
```

The launch directory becomes the agents' workspace. Several of them run at once with bash access and no sandbox, so use only a directory and environment that you are comfortable exposing.

A greeting or a trivial question makes a poor test. The mode reminder tells the model to handle such requests alone, and only substantive tasks are expected to trigger Workflow unprompted. A solo reply to small talk means that the reminder is being followed.

Two limits will come up once people ask for more than local experiments.

The first concerns how plans are expressed. Workflow currently accepts a flat list of subtask strings. If someone needs conditional steps, loops or a reduce stage, the typical approach is sandboxed orchestration scripts: the model writes a brief orchestration program, and an isolated interpreter runs it.

The second concerns the journal, which is a local JSON file today. Its production replacement, durable journaling, has to pass two tests. Ask whether the store outlasts a process restart, and whether it remains safe when several machines write to it at the same time. A candidate needs a yes to both.

Sandbox the bash tool before adapting the prototype for anything beyond local experimentation.